Imagine that the procedure behind `updating-crm-records` changes. The Skill should be updated, just as it would be if its evaluation scores declined, and the new version has to pass the full evaluation suite before promotion. Had the workflow been retired, or had evaluations consistently failed, deprecation would be the right call. These decisions about Agent Skills for Claude belong to the final lifecycle step, iterate or deprecate.